Some organizations see ordinary charges once the Claude API credits from a Max, Ultra, or Team plan are exhausted. Suppose a team spends its whole pooled Team credit for the month and its application keeps making requests: the additional usage is billed in the usual way. This treatment applies when the Console organization is invoiced through Anthropic sales.